The `claude-code/workflows/` directory in the GitHub repository anthropics/claude-code-playground collects end-to-end personal Claude Code setups. Each setup shows how one person, or one workflow, brings together `CLAUDE.md`, settings, hooks, skills, subagents and habits to get real work done. These are personal setups shared as-is, the same as the other Claude Code setups in the repository, and they are not recommendations.